An `agent_with_overrides` object, passed as `agent` when creating a Claude Managed Agents session (beta), identifies its base agent with `id` and optionally `version`. Leaving `version` out selects the agent's latest version. Five fields can be overridden alongside these, in any combination: `model`, `system`, `tools`, `mcp_servers`, and `skills`. The Ruby SDK spells the system prompt field `system_`.